**`web/dist` and static serving in the copilot-kit-ag-ui demo**

`web/dist` is the directory of built web files in the copilot-kit-ag-ui demo, the Claude Managed Agents finance assistant in Anthropic's claude-quickstarts repository. The server activates static serving only when this directory exists. For that reason the demo's `verify` skill lists it as a gotcha and tells Claude to run `npm run build` before probing a server launched with `npm start`.